Letting the Claude API itself pass a refused request to a second model keeps the retry out of the client, but model choice limits it. If the stream comes from Claude Haiku 5.5, the API can't do this retry when a safety classifier stops the response. The SDK's own retry, client-side fallback, handles only part of the streamed refusals on that model. The in-API option that Claude Haiku 5.5 lacks is called server-side fallback.